**Claude's token counter gave a higher number than I expected for my content. Am I paying for hidden tokens?**

No. The figure from the Claude API's `messages/count_tokens` method can include tokens that Anthropic adds automatically for system optimizations, and you are not billed for those system-added tokens. Billing reflects only the content you supply. Separately, the count is an estimate: when you actually create the message, the number of input tokens used might differ from it by a small amount. So there are two reasons the pre-send count may not line up exactly with what you are charged for: ordinary estimation drift, and added tokens that appear in the count but never in your bill.